The ai-governance-legal cold-start-interview skill offers to inventory 1-3 AI systems during setup. If the user accepts, Claude is to run the Add flow and the classification walk-through from the ai-inventory skill for each system and save the result here:

```
~/.claude/plugins/config/claude-for-legal/ai-governance-legal/ai-systems.yaml
```

Further systems can be entered later with `/ai-governance-legal:ai-inventory add`. Should the user decline, or have a jurisdiction footprint that excludes the EU, the skill has Claude note that in the config and continue.